A developability specialist wants the validation results for each designed binder lined up beside its scores, with the known binders and non-binders included for comparison. A run of the binder-gauntlet skill from Anthropic's anthropics/life-sciences repository produces files for that.

`dossier.md` is the skill's validation dossier. Alongside it, `dossier.csv` has one row per design and per control, keyed by sequence, so she can join it to `designs.csv`, the main table of designs. The format is defined in the skill's `references/dossier-template.md`. A further file, `controls/reference-points.md`, holds the control sequences' scores through the same screen. Part 3 of `rubric.md` asks for this table, and the design brief has it written first so that later numbers have something to be read against.